**The Mythos model missing from the Google managed and Foundry lists**

Three Mythos versions, Claude Mythos 5.2, 5.1 and 5, are listed for adaptive thinking (Claude choosing its own thinking depth per request) on Claude Models on Google Cloud (Google managed) and on Microsoft Foundry (hosted on Anthropic). Foundry hosted on Azure lists no Mythos model for the feature. One Mythos model is therefore left off all three lists, although the Claude API includes it: Claude Mythos Preview.